`agents-and-scopes.md` and `identity-profiles.md` are two of the reference files in `config-guide`, the skill for configuring @Claude in the claude-tag-troubleshoot plugin. The first file covers agents, agent scopes, the resolution chain and per-field inheritance. The second covers identity profiles, scopes, rules, credentials and repo permissions.